**Worked example: rolling out a remote MCP server to Claude Code groups, then undoing part of it**

An Enterprise organization uses group-based server-managed settings for Claude Code, with configurations for Platform and Mobile plus a catch-all for remaining members. It wants all of them to have one remote MCP (Model Context Protocol) server.

**Choosing the key.** Developers run Claude Code v2.1.259 or later, so `managedMcpServers` is available. The server uses `http`, one of the two types the key accepts, the other being `sse`. The team notes that, unlike a `managed-mcp.json` file, this key doesn't take exclusive control.

**Rolling out.** A script calls the Claude Code Managed Settings API (beta) with an Admin API key created by the Primary Owner. It makes three requests, one for each configuration. Because the API replaces what is stored, every request carries that configuration's complete settings with `managedMcpServers` added.

**Undoing it for Mobile.** The Mobile group asks to go back. An Owner opens that configuration's **Advanced** tab, picks the earlier version and clicks **Restore this version**, which saves those settings as the newest version. Mobile members receive them within about an hour, except for keys that apply only at the next launch.

**Reaching further back for Platform.** Platform wants the settings it had while it still used the organization-wide configuration. The Owner opens the organization-wide configuration page, selects an older version from the version menu there, and copies the settings into Platform's configuration. The Owner leaves **Restore this version** alone on that page, since clicking it would change the organization-wide configuration itself.